# The file looks big enough, so is the copy good?

Agents at a ski resort draft daily snow and lift reports on self-hosted Claude Managed Agents. During an upgrade, the database backup printed one error near the end, yet left a large encrypted file. The operator is tempted to judge it by size and carry on.

Any error at all makes that backup unusable. The operator finds and fixes the cause, then makes the backup again before continuing. For the second attempt, remember that the `age` encryption tool overwrites existing files, so the output goes under an unused name.

The strictness has a reason: the upgrade includes a database migration that can't be undone, and rolling back might depend on restoring this backup. After an error-free run, testing the backup is available as an optional way to confirm that it loads.